Data event logging in AWS CloudTrail is the configuration that makes inference calls on Claude Platform on AWS show up in your logs. CloudTrail classifies inference as a Data event, a category it records only after explicit setup, and that setup brings additional CloudTrail charges. Batch, file, skill, model and user profile operations are Data events too, as are usage and cost report operations, so they have the same requirement and are unlogged by default.